**Q: My manager offered her Team-plan Claude login for the final check on our published connector listing. Good enough for testing sign-up?**

Pick a different account. With sign-up from your connector (part of the Sign in with Claude beta), Claude shows a dialog box offering **Continue with Claude**, and testing it from the live listing calls for an account on a Free, Pro, Max, or Ultra plan. That account can't have your connector yet, and it can't have an account in your product. Open a browser that isn't logged in to your product, add the connector from the listing, click **Continue with Claude**, and finish connecting. The pages you pass through should be the same ones you saw on the connector's test page on claude.ai.